`stop_hook_active` is a field in the JSON input that Claude Code passes to a `Stop` hook, the user-defined command that can block Claude from stopping. A value of `true` means the hook already triggered a continuation. A script should read the field first and exit early in that case, since Claude Code overrides a `Stop` hook after eight consecutive blocks with no tool call in between. Exit code 0 allows Claude to stop.

```bash
#!/bin/bash
INPUT=$(cat)
if [ "$(echo "$INPUT" | jq -r '.stop_hook_active')" = "true" ]; then
  exit 0  # Allow Claude to stop
fi
# ... rest of your hook logic
```